**Q: My Claude Sonnet 5.5 request uses `"between_tools"`, not `"disabled"`, so thinking isn't technically disabled. The `high` effort limit shouldn't apply to me, right?**

It does apply. `"between_tools"` is the thinking type that Claude Sonnet 5.5 takes in place of `"disabled"`, and when these Claude API error messages say "thinking is disabled", the phrase covers both values. Pairing `"between_tools"` with `xhigh` or `max` effort therefore gets a 400 `invalid_request_error`, where `{level}` is the effort you sent:

```text
output_config.effort '{level}' is not supported when thinking is disabled on this model. Use effort 'high' or below, or enable thinking.
```

Send `{"type": "between_tools"}` with `output_config.effort` at `high` or lower. If you need a higher level, use adaptive thinking by leaving out `thinking` or sending `{"type": "adaptive"}`.